**Since the Zoom MCP tools can find meetings, Claude will use them to create or delete meetings too, won't it?**

No, the Zoom plugin's zoom-mcp skill sends those requests elsewhere. It treats creating a meeting, rescheduling a meeting, updating meeting settings and deleting a meeting as examples of deterministic operations. When a user asks for one, the skill tells Claude to route to the plugin's rest-api skill, the file `rest-api/SKILL.md`, instead of assuming that the current Zoom MCP surface exposes meeting CRUD, meaning create, read, update and delete operations. This rule appears in the skill's "Search and Act" guide, within the partner-built Zoom plugin in Anthropic's knowledge-work-plugins repository.